Account research is one of the example tasks for Claude Cowork. Its output is a one-page brief that covers two things: what changed at the account and where you fit. Sales teams can use Cowork this way to research any account before the first call, briefing Claude on the account and coming back to review the finished page.